**Host and path in an MCP tunnel address**

The host and the path of a tunneled Model Context Protocol (MCP) server's URL come from different places. The MCP tunnel (research preview on Claude Platform) supplies the host, `<subdomain>.<your-tunnel-domain>`. The upstream server, meaning the one in your network, determines the path, since the tunnel's proxy forwards it untouched. In `https://echo.YOUR_TUNNEL_DOMAIN_HERE/mcp`, the `/mcp` matches FastMCP's `streamable-http` transport. Other servers might serve at `/` or a custom path, so look it up in their documentation.